An esports league's admin bot groups Claude settings by the Slack channel that supplied them. It always looks for one ID field, and a few entries land in an "unknown" bucket.

In the Claude Tag API (beta, for Claude Enterprise organizations only), `sources` names the level behind each setting, and three source types point to a channel. They don't all share an ID field:

| `type` | Channel meant | ID field |
| --- | --- | --- |
| `slack_channel` | The channel itself | `slack_channel_id` |
| `slack_parent_channel` | The parent of a code channel, one started from another channel | `slack_channel_id` |
| `slack_grid_channel` | The same channel under another Enterprise Grid workspace | `slack` |

The `slack` field carries Slack's own `workspace_id` and `channel_id`. The bot should check `type` first and then read the matching field. For these types the ID field is never `null`.